**Comparison: Spara's description beside its tool list**

Spara's plugin listing in the Claude Marketplace has two parts that can be read against each other. A paragraph written in Spara's voice describes what its AI agents do, and a list names the plugin's 21 tools. Several subjects show up in both.

| Subject | What Spara's description says | Tool names on the listing |
|---|---|---|
| Agents | Spara agents talk directly to buyers | `create_agent_folder`, `get_agent_config`, `list_agents`, `propose_instruction_edit` |
| Channels | Conversations run across chat, phone, email, and text | `create_channel`, `get_channel`, `list_channels`, `update_channel` |
| Demos | Agents run interactive AI product demos | `list_product_demo_features` |

The channel row pairs two sets of four, and they are divided differently. Spara's description counts four ways of reaching a buyer: chat, phone, email, and text. The four channel tools are instead named by verb: create, get, list and update. None of the 21 tool names contains the word chat, phone, email or text.

Six further tools sit outside the table's rows and outside the plugin's lead, conversation and data-field tools. They are `analyze`, `askQuestion`, `getPage`, `searchDocumentation`, `list_voices` and `submit_feedback`. The descriptive paragraph makes claims about the agents' contact with buyers, while the tool list gives names only.